Before boarding a train, Sofia, a mobile developer, asks Claude in Slack to reproduce a bug. She keeps her laptop open out of worry that the job depends on her machine, and she wonders where the code that Claude is handling actually sits.

Claude Tag, the Slack product on Team and Enterprise plans, doesn't run tasks on her computer. It uses an ephemeral sandbox, a temporary working environment. The sandbox is created when a conversation starts, and it holds any code or files that Claude is working with during the task. When the conversation goes idle, the sandbox is discarded. Sofia therefore shouldn't treat it as storage. For work she wants to keep, she can ask Claude to deliver it, for example by opening a pull request or reporting findings in the thread.